Two roommates are planning their job searches with Claude and want current information about the market. Aisha sees a switch for online searching in her app. Ben looks for the same switch and can't find it, so he assumes his Claude can't look anything up.

The feature is Web Search, which lets Claude search the web for current information. Where the toggle exists, as it does for Aisha, Web Search has to be enabled before Claude can search. She should confirm it is on before asking about target companies or recent industry events.

Ben has the new Claude experience, which has no web search toggle. Nothing is missing from his setup: in that experience Claude searches the web when it helps. He can ask his question about current hiring in his field without turning anything on first.